Summ is a crypto tax service. According to its listing on the Claude marketplace, it takes transaction history from three kinds of places, namely exchanges, wallets and blockchains, and turns that history into crypto tax reports. The listing describes those reports as "accountant-ready". Summ appears on the marketplace because it offers a connector that links a user's Summ account to an AI assistant.